**I track our Claude API spend. When the API throws away thinking that no longer matches the conversation, do those tokens still show up on the bill?**

The discarded blocks themselves aren't billed. That applies when a request sends the `thinking-binding-controls-2026-08-01` beta header with `thinking.block_binding.prefix_mismatch_behavior` set to `"drop_block"`, which removes blocks that fail the prefix check. That check tests whether `system`, `tools`, and earlier messages still match what a block was produced under.

Don't record it as a saving, though, because dropping thinking can still cost more. Use it to recover a conversation that hit the 400 error, and avoid applying it everywhere to hide errors. For comparison, when the setting is unset and Claude Sonnet 5.5 or Claude Opus 5.5 accepts failing blocks without an error, you do pay for them.